Amara builds a research assistant for grant writers on the Claude API. Her users paste deadlines, links and cited reports back into the chat by hand every time the history gets shortened.

The Key References section in the Claude Cookbook's "Session memory compaction" recipe (Python, `claude-sonnet-4-6`) is meant for such details. It is the last of six sections in session memory, the structured summary that takes the place of older messages. Amara adds it to her summarization prompt:

```
## Key References
Important details needed to continue:
- Identifiers: IDs, paths, URLs, names, keys
- Values: numbers, dates, configurations, credentials (redacted)
- Context: relevant background information, constraints, preferences
- Citations: sources referenced during the conversation
```

A deadline counts as a value, a link as an identifier, a funder's page limit as context, and a quoted report as a citation. Any credentials appear only in redacted form.